# Code Review: Latency of an Order-Support Agent on the Claude API

The Python below runs the tools that Claude requests in one response. All names belong to the application.

```python
TOOLS = {
    "get_order": get_order,            # called first on every ticket
    "csv_to_json": csv_to_json,
    "carrier_status": carrier_status,  # slow external service
    "issue_refund": issue_refund,
}

def run_calls(calls):
    results = []
    for name, args in calls:
        results.append(TOOLS[name](**args))
    return results
```

**`get_order` can be prefetched.** Our tickets carry an order number and always begin with this lookup. Since the call is predictable, run it before the first request to Claude and include the order in the first user turn.

**Time the prefetch three ways.** The order data adds input tokens to the calls that remain, and the first call may now think before it outputs anything. Report the typical wait and the slow tail. Customers watch this chat, so report time to first visible output as well.

**`csv_to_json` shouldn't involve the model.** A format conversion is work the application can do without a model call, as are key lookups and arithmetic. Convert the data in code.

**`carrier_status` needs attention.** Cache the results of repeated lookups and add a timeout. Where the ticket allows, move it off the critical path, the chain of steps the user waits on. Async tools are one route: the application answers a slow custom tool's call right away, and Claude continues working while the tool runs.

**The loop serializes everything.** Independent lookups requested in one response should run concurrently. Please also confirm that the request code doesn't disable parallel tool calls. Leave `issue_refund` out of that change for now, because a tool with side effects or ordering requirements may need to remain sequential.